# Practice postmortem: the keystrokes that went nowhere

This exercise describes an imagined fault in a Python executor, the code that runs calls from Claude's browser use tool (`browser_toolset_20260801`) against the application's own browser.

**What happened.** `claude-opus-5-6` returned three calls in one turn: `left_click` on a search box, `type`, and `key`. The click handler raised an exception. The executor logged it, skipped that result, and ran the other two calls, so the text was typed with no search box selected. The API then rejected the next request.

**Cause 1: a missing result.** Every `tool_use` block needs a `tool_result`, or the following request is refused. That holds for failed calls, for members the executor never implemented, and for members the application disabled. Each gets an error result.

**Cause 2: continuing after a failure.** The `type` and `key` calls were planned on the assumption that the click would succeed, so they should not have run.

**Fix.** Apply the halt rule: describe the failure in text with `is_error: true`, then answer the remaining calls without running them.

```python
NOT_EXECUTED = "Not executed: an earlier action in this turn failed."

if failed:
    result["content"] = NOT_EXECUTED
    result["is_error"] = True
else:
    try:
        result["content"] = handle_browser_action(block.name, block.input)
    except Exception as err:
        result["content"] = f"Error: {err}"
        result["is_error"] = True
        failed = True
tool_results.append(result)
```

This fragment runs once for each `block` in the turn, with `failed` starting as `False` and `result` already holding the block's identifiers. The dispatcher `handle_browser_action` maps member names to handlers and ends with `raise ValueError(f"Unknown or unimplemented member: {name}")`, so an unsupported member lands in the same `except` branch and is answered as an error.